The API's note on writing speed for Claude Opus 5.6 is free of charge but still uses capacity. The API adds this short text to the system prompt so that the model knows approximately how fast it writes. Developers pay nothing for the note's text. It does count toward the context window, and where a request uses a task budget, it counts toward that budget as well.